A user planning an AI workflow over Zoom data may want a recommended MCP strategy, a statement of connector expectations, and notes on risks and setup. If REST is also required, the hybrid boundaries matter too, and links to relevant skills point to further work. That set of five deliverables is the output defined for /setup-zoom-mcp in the Zoom plugin of Anthropic's knowledge-work-plugins repository.